**The spend-limit class isn't found next to the rate-limit class**

An import of the spend-limit error can fail if you assume it shares a location with the other Claude API SDK errors. Error-code types are kept apart. Java needs two packages:

```java
import com.anthropic.errors.RateLimitException;
import com.anthropic.models.EnforcedSpendLimitReachedException;
```

PHP places general exceptions in `Anthropic\Core\Exceptions` but names the code's class `Anthropic\EnforcedSpendLimitReachedException`. Ruby's general classes are in `Anthropic::Errors`, while the code's class is `Anthropic::EnforcedSpendLimitReachedError`. For Rust, take `CallError` and `StreamError` from the `anthropic` crate's root and `ErrorCode` from `anthropic::error`.